**Q: I assumed the Bedrock client in Anthropic's TypeScript SDK couldn't count tokens. Is that still true, or did it change at some point?**

That changed on 2026-12-16. Version 1.4.0 of Anthropic's TypeScript Bedrock SDK, published as `@anthropic-ai/bedrock-sdk`, added support for token counting on the Bedrock client. If your assumption comes from working with an earlier release, such as 1.3.0 from 2026-12-09, it predates the feature. Check which version of `@anthropic-ai/bedrock-sdk` your project has installed, and upgrade if it is older than 1.4.0, the release in which token counting arrived on the Bedrock client.